**Turn-2 nudge on executors that consult late**

A turn-2 nudge is a reminder, sent before the second assistant turn, asking an executor model to call its advisor model through Claude's advisor tool (beta). It can work against executors whose habit is to consult late. Anthropic tested it on workloads where the first advisor call normally came at turn 7 or later, and the nudge correlated with a task performance drop of 3 to 4 percentage points. A prompted call may happen before the executor has read the problem or collected context, taking the place of a better-timed call.